**What does "Stamped for merge queue" mean on a Claude Approvals check?**

It means Claude Approvals passed that commit without evaluating it. A GitHub merge queue creates its own commits, and Approvals doesn't evaluate them against your policy, the repository file that says who has to approve a pull request. It normally marks them as passed and titles the check **Stamped for merge queue**. Don't read that result as a second evaluation of the change.

Two cases look different. A pull request that was last evaluated in observe mode normally gets a neutral check on its queue commit, with a title starting **(observe mode)**. And if your GitHub organization hasn't accepted the Claude GitHub App's **Merge queues** permission, the queue's commits get no check at all.